**Long waits blocked on a cloud provider setup**

Anneliese's team runs Claude Code through Bedrock. Their habit was to have Claude wait for a slow deployment by running a long `sleep` in the foreground and checking afterward. After an update, that wait gets blocked.

Claude Code 2.1.310 (October 23, 2026) explains the change. The release added the Monitor tool and plugin monitors on Bedrock, Vertex and Foundry, and also in setups where telemetry or nonessential traffic is disabled. In the same release, long foreground sleeps became blocked in all of those setups too. Anneliese's Bedrock sessions thus gained the Monitor tool and lost the long foreground sleep together, so she drops the sleep instruction and asks Claude to use the Monitor tool. A colleague who has telemetry disabled sees the same pair of changes.